A trailing slash counts when Zoom OAuth redirect addresses are compared, and so do the scheme, host and path. The value sent in the token exchange has to be identical to what is set in the app's Marketplace configuration. The OAuth runbook in the partner-built Zoom plugin for Claude states this exact-match requirement for the `redirect_uri` parameter and makes confirming it one of its preflight steps.